A translation marketplace wants a Slack message each evening with the dollars spent on Claude so far that day. The developer's script calls `GET /v1/organizations/cost_report` on the company's Console organization, and the latest figure is always yesterday's.

That legacy Admin API report on Claude Platform is daily and stops at the last UTC midnight, so it can't show the current day. It also leaves out Priority Tier costs, unlike the legacy `usage_report/messages`.

Today's dollars come only from `GET /v1/organizations/analytics/cost`, part of the beta Usage and Cost Analytics API, and only up to the response's `data_refreshed_at`, the marker of where complete data ends. Data there typically lands within 4 hours and can take up to 24. The script should switch endpoints and print the `data_refreshed_at` time beside the total, so readers know how much of the day the figure covers.